An internal auditor, Helen, is mapping what each part of a legal triage agent can reach. She has arrived at the middle of the pipeline, where launches are judged for risk and the work is coordinated.

In Launch Radar, the Claude Managed Agent template in anthropics/claude-for-legal, this middle tier holds `risk-classifier` and the orchestrator, and it does not touch untrusted tracker content. The tier's tools are `Read`, `Grep`, `Glob` and `Agent`.

The two members differ in their connections. `risk-classifier` has no MCP connector and no network. It works from the validated list of launches returned by `tracker-reader`, plus the user's calibration file, which records the counsel's risk judgments. The orchestrator alone in this tier has connectors, read-only ones to Linear, Jira, Asana and Drive. It holds no Write tool and never parses raw ticket bodies itself.